**Worked example: tracing two queries through the `zoom-general` router**

The `zoom-general` skill in the partner-built Zoom plugin (Anthropic's knowledge-work-plugins repository) includes a minimal TypeScript router. Its `detectSignals` function lowercases a query and tests it for these substrings:

| Signal | Keywords |
|---|---|
| `meetingCustomUi` | 'zoom meeting', 'custom ui', 'component view', 'embed meeting' |
| `customVideo` | 'video sdk', 'custom video session', 'peer-video-state-change' |
| `restApi` | 'rest api', '/v2/', 'create meeting', 'list users', 's2s oauth' |
| `webhooks` | 'webhook', 'x-zm-signature', 'event subscription', 'crc' |
| `oauth` | 'oauth', 'pkce', 'token refresh', 'account_credentials' |
| `mcp` | 'zoom mcp', 'agentic retrieval', 'tools/list', 'semantic meeting search' |

`pickPrimarySkill` then takes the first match in order:

```ts
if (s.meetingCustomUi) return 'zoom-meeting-sdk-web-component-view';
if (s.mcp) return 'zoom-mcp';
if (s.restApi) return 'zoom-rest-api';
if (s.customVideo) return 'zoom-video-sdk';
return 'zoom-general';
```

Finally, `buildChain` adds secondary skills that are signalled and not yet present:

```ts
if (s.oauth && !chain.includes('zoom-oauth')) chain.push('zoom-oauth');
if (s.webhooks && !chain.includes('zoom-webhooks')) chain.push('zoom-webhooks');
```

**Query 1: "Build a custom video UI for a Zoom meeting on web".** The lowercased text contains 'zoom meeting', so the first test succeeds. No OAuth or webhook keyword appears, which leaves the single route that the skill documents: `zoom-meeting-sdk-web-component-view`.

**Query 2: "Create a meeting, configure webhooks, and handle OAuth token refresh".** The skill gives this route as `zoom-rest-api -> zoom-oauth -> zoom-webhooks`. The keywords 'oauth' and 'token refresh' set the OAuth signal and 'webhook' sets the webhook signal, and OAuth comes second in the chain because `buildChain` tests it first. The minimal keyword list holds 'create meeting', which is not a literal substring of "create a meeting". The full TypeScript implementation, along with the handoff contract, is in `references/routing-implementation.md`.